A Rust service reaches Claude on Amazon Bedrock by adding the `anthropic` crate with its `bedrock` feature and `tokio` with `macros` and `rt-multi-thread`:

```bash
cargo add anthropic --features bedrock
cargo add tokio --features macros,rt-multi-thread
```

No release of this SDK predates API version `2026-10-21`, and Claude models numbered 4.6 or lower on `bedrock-runtime` can answer that version with a 400 error. For those models, the fix is a client header: set `anthropic-version` to `bedrock-2023-05-31`.